MailProbe, an email verification plugin in the Claude marketplace, makes two statements in its listing about how it operates. The first concerns the address being checked: "Nothing is sent to the address." The second concerns location: "Hosted in the EU." Both are claims from the plugin's own listing, which presents MailProbe as a way to verify email addresses in real time from an assistant.